A TypeScript developer is debugging a coding assistant on Claude Managed Agents. User messages sometimes seem to go unanswered, and she wants to separate sending, fetching history and listening for live updates in her traces.

OpenTelemetry spans from the Anthropic SDK and the Claude API give each session event endpoint its own name:

- `anthropic.sessions.events.send` for `POST /v1/sessions/{session_id}/events`
- `anthropic.sessions.events.list` for `GET /v1/sessions/{session_id}/events`
- `anthropic.sessions.events.stream` for `GET /v1/sessions/{session_id}/events/stream`

Her call to `client.beta.sessions.events.send()` appears as `anthropic.sessions.events.send`, since span names leave out `beta`. Sending and listing share a path, so the span name is a clear way to tell them apart. The SDK span for `anthropic.sessions.events.stream`, a stream that never completes, has the status unset, or `ERROR` if the stream fails.